An admin who wants to learn whether Anthropic staff have seen the organization's data on Claude Platform should open the Activity Feed of the Compliance API. Human views are logged there by a feature called Access Transparency, as long as the access is within what that feature covers. The entries to search for have the type `anthropic_access`.